**Worked example: a product-rotation clip with Kling 3 Pro**

Suppose a user of the QuickDesign CLI (`@quickdesign/cli`) wants five seconds of b-roll, meaning supplementary footage, that shows a ceramic mug turning on a table. The budget is tight and nobody speaks. The QuickDesign skill names this kind of job as a fit for Kling 3 Pro: simple animation with no spoken voiceover, non-UGC footage such as a product rotation, and no need for voice continuity or multi-product reference fidelity.

Five seconds falls inside the model's range of 3 to 15 seconds. Pricing is by `duration_lookup`, a discrete cost per duration, so the user checks it before submitting:

```bash
quickdesign cost kling-3-pro -d 5
```

The prompt follows the skill's compact skeleton for Kling 3 Pro:

```
<scene description>. <action / motion verbs OK here, unlike Seedance>.
<aspect ratio> format.
```

Filled in, with the aspect ratio left for the user to choose, it might read:

```
A white ceramic mug on a wooden table. The mug rotates as the camera slowly zooms in.
<aspect ratio> format. No music score. No subtitles.
```

The phrase "slowly zooms in" is deliberate. According to the skill, camera-motion verbs of this kind, along with "pans left" and "tracking shot", work better in Kling 3 Pro than in Seedance 2.0 R2V, since Kling gives cleaner cinematic motion when it is directed explicitly.

The last two sentences are a precaution. The skill says the subtitle and music defaults of Kling 3 Pro are less aggressive than those of Seedance, yet it still advises adding `No music score.` and `No subtitles.` to be safe.